**The ACME Tickets merchant portal**

The merchant portal is the seller-facing surface of ACME Tickets, the entertainment demo in the GitHub repository anthropics/commerce-agents. It shows each event's pacing, which the demo presents as sell-through per tier against a comparable baseline. It stages three kinds of change: hold releases, price moves and promotions. Staged changes are applied from the preview card, and they take effect on the same seats that the storefront sells.